**What arguments does `get_test_data` take in the Claude Cookbook's synthetic test data notebook?**

It takes three, in this order: the prompt template, the list of examples, and the planning text. In the Python notebook "Generate synthetic test data for your prompt template", which uses the `anthropic` SDK with `claude-sonnet-5-5`, the call looks like this:

```python
planning_text = None
USER_EXAMPLES = []
result = get_test_data(prompt_template, USER_EXAMPLES, planning_text)
```

`prompt_template` is your prompt with double-bracketed variables such as `{{DOCUMENTS}}` and `{{QUESTION}}`. `USER_EXAMPLES` is a list of dictionaries that map variable names to example values, and it can start empty. `planning_text` is the plan for producing realistic values. It starts as `None` on the first run, and later runs pass in a plan that Claude wrote earlier. `get_test_data` is a helper defined in the notebook itself.